**Every request I send Claude starts with the same long preamble, and it feels slow and pricey. Will context editing fix that?**

Prompt caching is the feature aimed at that problem. It caches prompt prefixes, meaning the opening portion of a prompt, and doing so reduces both cost and latency on Claude Platform. Context editing addresses something else: it selectively clears content such as old tool results and earlier thinking blocks as the conversation history grows. It is in beta, is invoked with `context_management` on `/v1/messages`, and needs the beta header `context-management-2025-06-27`. The two features are not independent, because context editing interacts with the prompt cache. If you end up using both, account for that interaction when you plan the setup.